Cell-level citation is required in an Excel data pack: each data cell carries comments and links that point to a document page number, a URL or a data source reference. The workbook must also note any limitations in the data, give the rationale for its assumptions and explain every normalization adjustment. Claude confirms these points under the Documentation heading of the final delivery checklist in datapack-builder, a skill that belongs to Anthropic's investment-banking plugin in the financial-services repository on GitHub.